# Worked example: logging a website build with the TypeScript Agent SDK

The goal is a console log of Claude's todo list while it builds a small site through the Claude Agent SDK. The `env` setting keeps the Task tools available on models where Claude Code doesn't provide them by default.

```typescript
import { query } from "@anthropic-ai/claude-agent-sdk";

try {
  for await (const message of query({
    prompt: "Create a static website with a home page, an about page, and a shared stylesheet, and track progress with todos",
    options: { maxTurns: 15, permissionMode: "acceptEdits", env: { ...process.env, CLAUDE_CODE_ENABLE_TODO_TOOLS: "1" } },
  })) {
    if (message.type !== "assistant") continue;
    for (const block of message.message.content) {
      if (block.type !== "tool_use") continue;
      if (block.name === "TaskCreate") {
        const input = block.input as { subject: string };
        console.log(`+ ${input.subject}`);
      } else if (block.name === "TaskUpdate") {
        const input = block.input as { taskId?: string; id?: string; task_id?: string; status?: string };
        const taskId = input.taskId ?? input.id ?? input.task_id;
        if (taskId && input.status) console.log(`  ${taskId} -> ${input.status}`);
      }
    }
  }
} catch (error) {
  console.log(`Session ended with an error: ${error}`);
}
```

**Permissions.** Building the site means writing files, and `permissionMode: "acceptEdits"` auto-approves those edits.

**Reading the output.** Each `TaskCreate` call prints a `+` line with the task's subject, and that todo starts as `pending`. Each `TaskUpdate` with a status prints the task ID and the new status: `in_progress` when Claude begins the item, completed once it finishes successfully, and `deleted` if Claude removes an item it no longer needs.

**The log's limit.** The `+` lines omit the assigned IDs, so nothing in this output ties a status line back to a subject. Capture the IDs separately if you need that link.

**Two endings.** Normally the agent finishes and yields its final result message. If the 15 turns run out first, that message's `subtype` is `error_max_turns`, after which this single-shot `query()` throws an error containing `Reached maximum number of turns`. The catch block handles it and exits cleanly.